**Is there an official way to have Claude pick up a half-finished answer instead of generating the whole thing again? And is it GA or beta?**

There is, and it launched as a beta. Anthropic released Resumable Messages for the Claude API on December 22, 2026. The feature lets Claude continue an interrupted response from the point where it stopped. To use it, your requests need this beta header:

```
resumption-2026-10-08
```

A response that stops at `max_tokens`, at the server timeout, or with `pause_turn` can return a resumption token. Your client sends the complete blocks back along with that token, and Claude carries on from there. The date inside the header name differs from the launch date, so copy the value exactly.